**Q: I've inherited a Power BI file with a long chain of Power Query steps and want a second pair of eyes on the joins and folding. I believe Power BI Skills - Automations.app covers query folding. Is that so?**

Yes, query folding is named in the description of the `power-bi-power-query` skill. The Claude marketplace listing for the Power BI Skills - Automations.app plugin says this skill is to "Review Power Query M transformations, data types, joins, query folding, and data quality for Power BI." M is the language in which Power Query transformations are written. The listing frames it as a review skill with five subjects, so joins and query folding sit alongside the M transformations themselves, data types and data quality.